**Chat and Cowork unified and local projects in Claude Desktop**

When **Chat and Cowork unified** is on for a Claude Enterprise user, Claude Desktop moves that user's local projects to their Claude account, including projects migrated from a cloud provider setup. A project's details, such as its name, description, and instructions, go to the account. Its folders, files, and sessions stay on the computer. Claude Desktop can also move the same user's scheduled tasks in the Claude tab to the cloud.